When a NetSuite cost field matches the sell price on every one of a plant's parts, it is really a price, and quoting from it gives zero margin. Claude for Manufacturing's sample plant profile records that case with the note "equals sell price on all 10 parts: not a cost basis" next to the purchase price field `cost`. The same entry lists `averagecost` for average cost, `lastpurchaseprice` for last purchase, and standard cost as "not used (Standard Costing off)". That entry is the Cost fields line of the ERP scope section.